The library consortium where Hana works has put its catalogue behind an MCP (Model Context Protocol) server. She has the web address on a sticky note and wants an agent that can reach it, but she isn't sure how to describe the server in her request.

Claude Managed Agents (beta) takes it as one entry in the `mcp_servers` array of `POST /v1/agents`, with the header `anthropic-beta: managed-agents-2026-04-01`. An entry has three fields: `type`, which is `"url"`; `name`, 1–255 characters long and unique within the array; and `url`, the server's endpoint, up to 2048 characters.

```json
"mcp_servers": [
  {"type": "url", "name": "catalogue", "url": "https://example.com/mcp"}
]
```

The name is the handle that `mcp_toolset` configurations use to point at the server. Hana must add an `mcp_toolset` to `tools` that references `catalogue`, because a server nothing references is rejected.